Conditions attach to several environment webhooks in Claude Managed Agents (beta). `environment.updated` needs at least one changed field, so a no-op update emits nothing. `environment.archived` is not sent again when an already-archived environment is re-archived. `environment.deleted` does fire for an environment that had been archived earlier, and it is final because no object is left to fetch. An environment's work items emit no webhook events.